**Reference files of the plugin-settings skill**

The plugin-settings skill, one of the skills in the plugin-dev toolkit in anthropics/claude-plugins-official, comes with two reference files for detailed implementation patterns. `references/parsing-techniques.md` is a complete guide to parsing YAML frontmatter and markdown bodies. `references/real-world-examples.md` is a deep dive into how the multi-agent-swarm and ralph-loop plugins implement the settings pattern, in which a Claude Code plugin keeps its configuration in `.claude/plugin-name.local.md`.